**`remote.defaultEnvironmentId` in Claude Code**

`remote.defaultEnvironmentId` is a Claude Code setting that picks the default cloud environment for cloud sessions you create from the CLI, such as with `claude --cloud`. Its value is a string holding an environment ID. An ID of the form `env_...` names an Anthropic-hosted environment, and an ID of the form `ccpool_...` names a self-hosted one. The key is unset by default, and in that state Claude Code picks an environment from your list.